The API of a self-hosted Claude Managed Agents server matches the API of Anthropic's hosted Managed Agents service. Three kinds of client can call it: the official SDK, cURL, and the `ant` CLI. Compared with the hosted service, exactly two settings differ. The base URL becomes the address of your server, and a server API key takes the place of the Claude API key.